**MCP tunnels: availability and credentials**

MCP tunnels on Claude Platform are in research preview, and trying them requires requesting access at https://claude.com/form/mcp-tunnels. On Claude Platform, calls to the Tunnels REST API use a token obtained through Workload Identity Federation plus a fixed set of request headers. Claude Enterprise is a separate case: a tunnel there has its own tunnel credentials, and the Claude Platform token and headers do not describe it.